**Q: I thought the Claude Science desktop app needed WSL on Windows. Is that true, and how would I run it from Linux there?**

The Windows app doesn't need Windows Subsystem for Linux (WSL). WSL matters only for running the Linux command-line version, which requires WSL 2 (not WSL 1) with Ubuntu 24.04 or later. With that version already installed, run this in the Ubuntu terminal:

```bash
claude-science serve --port 8765 --no-browser
```

Open the printed link, which starts with `http://127.0.0.1:8765`, in a Windows browser. Projects created there stay in WSL, while the Windows app keeps its own.

The standalone app has closed and is no longer offered for download. Access ended on December 16, 2026 (January 8, 2027 for Enterprise), and Claude Science is now in Claude.